If a skill in Anthropic's small-business plugin was built for a single country's tax regime, it tells the owner about that limit, per `shared/currency-and-locale.md`. Stating the limit describes what the skill covers and places no vendor above another. For that reason the disclosure stays in place under the plugin's connector neutrality rule, which names honesty about scope as something it leaves unchanged.